**Security review notes: four exposures and their controls in a Claude Enterprise MCP tunnel**

These notes cover the Helm chart, in which every pod runs the tunnel client and the proxy. The chart uses the word `gateway` for the pods and for the proxy.

**Exposure 1: another process calls the proxy.** The proxy performs no authentication of its caller, so a process able to reach it can reach your MCP servers. The chart's NetworkPolicy blocks all ingress to the pods, but only on a cluster whose network plugin enforces it. Ask for confirmation of that enforcement.

**Exposure 2: a route leads to an unprotected server.** Routes should point only at MCP servers that require OAuth. Their authorization server may also be routed when sign-in needs it. It needs a route if it is inside your network or if its source-IP allowlist blocks Anthropic.

**Exposure 3: server-side request forgery.** Look for `upstream.allowed_ips` beside `routes` in `values.yaml`. It replaces the default private ranges and should hold the narrowest IPv4 ranges covering the routed servers.

**Exposure 4: the egress policy omits a destination.** In an install behind a forward proxy, `networkPolicy` appears in the values only if the chart's egress policy is in use:

```yaml
networkPolicy:
  egress:
    enabled: true
    anthropic: {port: 3128, cidrs: [10.20.0.15/32]}
    mcpServers:
      - {labels: {app: docs-mcp}, namespace: docs, port: 8080}
      - {cidr: 10.0.12.7/32, port: 9000}
```

Here `anthropic` describes the forward proxy, by port and IP ranges. Verify that `mcpServers` is complete. Its first entry ends the default rule that allowed pods in the release's namespace, so MCP servers running there need entries as well.